Viktor's energy-trading team serves Opus 4.7 through a custom model endpoint on Amazon Bedrock. He wants Claude Code to use it for Opus requests, show a readable label rather than the ARN, and keep its reasoning features available.

Four environment variables handle this:

```bash
export ANTHROPIC_DEFAULT_OPUS_MODEL='arn:aws:bedrock:us-east-1:123456789012:custom-model/abc'
export ANTHROPIC_DEFAULT_OPUS_MODEL_NAME='Opus via Bedrock'
export ANTHROPIC_DEFAULT_OPUS_MODEL_DESCRIPTION='Opus 4.7 routed through a Bedrock custom endpoint'
export ANTHROPIC_DEFAULT_OPUS_MODEL_SUPPORTED_CAPABILITIES='effort,xhigh_effort,max_effort,thinking,adaptive_thinking,interleaved_thinking'
```

The first pins the `opus` alias to the custom model ARN, which Viktor replaces with his own. The second and third set the name and description in the `/model` picker. The fourth declares capabilities, which matters because Claude Code detects features by matching model IDs against known patterns and ARNs often don't match. It enables effort levels including `xhigh` and `max`, extended thinking, adaptive reasoning, and thinking between tool calls. Any capability left off the list is disabled for that model.